**Q: I keep mixing up what changed at Claude 4.6 versus 4.7. Did `budget_tokens` and prefill both break at the same version?**

They have different thresholds.

- **From Claude 4.6:** move from extended thinking to adaptive thinking and control thinking depth with effort. Prefilled responses on the last assistant turn, where you write the start of Claude's reply, are no longer supported. Claude Mythos Preview doesn't support them either.
- **From Claude 4.7:** the Claude API returns a 400 error for `budget_tokens`. SDK spellings are `budgetTokens` in Java and PHP, and `BudgetTokens` in C# and Go.

So the prefill cutoff and the recommended thinking change arrive at 4.6, and the 400 error for the old budget setting applies to 4.7 and later models.